Quotes at a 3D-printing bureau come from an agent that runs scripts on customer models to estimate material use. On the hosted service, the app asked Anthropic's side to provide the place where those scripts run. The same request to the bureau's new self-hosted Claude Managed Agents server comes back as a `400` error.

That request creates a cloud environment, and cloud environments aren't available on a self-hosted server. The app should create a `self_hosted` environment and deploy workers for it. Workers poll the environment for work, and one should be polling at all times, because a session without a worker stalls with no error at the first call that needs one.

If the bureau already runs self-hosted sandboxes with the hosted service, those workers can be reused. They need reconfiguring so that they point at the self-hosted server.